# What an MCP session meant before SEP-2567

In the Model Context Protocol (MCP), a session was a protocol-level scope, identified by the `Mcp-Session-Id` header, to which servers could attach state. SEP-2567, a Standards Track proposal created on 2026-03-11 with status Final, removes that concept. The proposal is preserved as a historical record of the accepted design, and the current MCP specification holds the authoritative requirements.

Its argument starts from a gap. The specification of that time never said when a session begins or when it ends, because the answer depended on the host application. Deployed clients filled the gap in different ways, and few of them matched a session to a conversation. SEP-2567 described the landscape like this:

| Kind of client | When a new session was created |
| - | - |
| ChatGPT | For every individual tool call (Claude.ai had done the same until shortly before the proposal) |
| Most desktop and IDE clients | At application launch, then kept for the lifetime of the process |
| Web clients | Typically once per page load |

Two further questions had no dependable answer. The first was resumption: after a disconnect or a restart, almost no client picked up its earlier session. The second concerned subagents, the helper agents that a parent agent spawns. A subagent might share its parent's session or receive one of its own, and no convention settled which.

Sessions were mandatory in the specification when the proposal was written, so making them optional might look like a gentler fix. SEP-2567 states that the problems of session scoping, including the undefined lifetime and list endpoints such as `tools/list` that cannot be cached across sessions, apply equally whether sessions are mandatory or optional.